A sole employment lawyer at a software company with no central office learns by chance that an engineer now works from a state missing from her list. Nobody had told legal.

The cold-start-interview skill in the employment-legal plugin, from Anthropic's claude-for-legal repository, has a question aimed at this pattern. When the user has no jurisdiction document to share, the setup interview asks, "Remote-first or office-based?" The skill gives its reason in one line: "Remote-first means the footprint keeps expanding without anyone telling you." The footprint is the set of states and countries where the employer has employees.

A changing footprint matters because, in the skill's words, "The right answer in Texas is the wrong answer in California." She would answer remote-first, alongside the interview's questions on states, countries and the state with the most employees.